An ebook publisher's proofreading agent runs for long stretches, and the developer wants a callback in just two cases: the agent waits for input, or the session ends. She isn't sure where the address goes or how to filter out everything else.

She needs a webhook endpoint for Claude Managed Agents (beta; Claude API and Claude Platform on AWS). Endpoints are registered on the Webhooks page of the Claude Console, `platform.claude.com/settings/webhooks?workspace=default`. Each belongs to one workspace, so she first selects the right one in the workspace picker.

Three things define the endpoint:

- **URL:** her receiver's address, HTTPS on port 443 with a publicly resolvable hostname.
- **Event types:** the `data.type` values to receive, here `session.status_idled` and `session.status_terminated`. Unsubscribed types aren't delivered, which provides her filter.
- **Signing secret:** generated at creation, shown once and used to verify deliveries.